Four thousand site agreements sit behind a billboard company's roadside inventory, and management wants to know what they say before repricing. The current plan is to hire temporary reviewers for the summer. A developer wonders whether software could take the first pass.

This situation is one of the key indicators for using a large language model (LLM) such as Claude: many documents that must be reviewed efficiently and affordably. Done by hand, large-scale review is slow and expensive. Claude can process and summarize vast amounts of legal documents rapidly, which significantly cuts both time and cost. Due diligence, contract analysis and litigation discovery gain particular value, and the billboard project is contract analysis.

Before building, the developer lists the details each summary must extract and sets success criteria. Legal summaries must be accurate, so Claude Opus 5.6 is the model to start with.